**Idle sessions stopping with nobody touching them**

Sofia leads a small platform team and runs many Claude Code background sessions on a memory-starved development machine. These are conversations that keep going without a terminal attached. She notices in agent view, the research-preview screen opened with `claude agents`, that several idle ones have stopped, including one she had pinned. She didn't stop any of them.

The likely actor is the supervisor, the Claude Code process that runs background sessions. When memory on the host stays low, the supervisor stops idle sessions on its own to free resources. Pinned sessions are spared at first, but if stopping the other idle sessions freed nothing, the supervisor stops idle pinned sessions too.

Pinning therefore doesn't guarantee that an idle session survives sustained low memory. Sofia's remedy is to free up memory on the host.